**Q: How do I get raw audio out of a meeting with the Zoom Meeting SDK for Windows in C++?**

The `zoom-meeting-sdk-windows` skill in the partner-built Zoom plugin for Claude shows three steps. Include `<rawdata/rawdata_audio_helper_interface.h>`. Write a delegate, meaning a class that derives from `IZoomSDKAudioRawDataDelegate` and receives audio through callbacks. Then get the audio helper from `GetAudioRawdataHelper()` and subscribe an instance of your delegate to it.

```cpp
#include <rawdata/rawdata_audio_helper_interface.h>

class ZoomSDKAudioRawDataDelegate : public IZoomSDKAudioRawDataDelegate {
public:
    void onMixedAudioRawDataReceived(AudioRawData* data) override {
        // Process PCM audio (mixed from all participants)
    }
    void onOneWayAudioRawDataReceived(AudioRawData* data, uint32_t node_id) override {
        // Process audio from specific participant
    }
};

IZoomSDKAudioRawDataHelper* audioHelper = GetAudioRawdataHelper();
audioHelper->subscribe(new ZoomSDKAudioRawDataDelegate());
```